# Lab Notebook: Three Attempts at a First `block_binding` Request

Goal: get the Claude Messages API to enforce preserved thinking on one saved Claude Fable 5.2 conversation. Preserved thinking checks each replayed `thinking` block against the system prompt, tools and messages that came before it.

**Attempt 1.** Added `block_binding` inside `thinking` and sent no beta header. The result was a 400 whose message ended in `block_binding: Extra inputs are not permitted`. My first reading was that the check had caught an edit. That reading was wrong: this is the current response to the field arriving without its header, and it does not show that any check took place.

**Attempt 2.** Added `anthropic-beta: thinking-binding-controls-2026-08-01`, but a config override had left this in the body:

```json
"thinking": {"type": "disabled", "block_binding": {"prefix_mismatch_behavior": "drop_block"}}
```

Another 400. Pairing `block_binding` with `"disabled"` thinking fails on all Claude models, so switching models would not have helped.

**Attempt 3.** Changed the type to `adaptive` and replayed the entire history with its thinking blocks exactly as received:

```http
POST /v1/messages
anthropic-beta: thinking-binding-controls-2026-08-01

{"model": "<target model>", "max_tokens": 4096,
 "thinking": {"type": "adaptive", "block_binding": {"prefix_mismatch_behavior": "drop_block"}},
 "system": ..., "tools": [...],
 "messages": [ ...entire history... ]}
```

This shape was accepted.

**Notes on the field.** The name is `prefix_mismatch_behavior`, spelled exactly so, and it sits under `thinking.block_binding`. Two values exist. With `"error"`, a history edit fails the request. With `"drop_block"`, the request proceeds and loses the reasoning after the edit point, which is the behavior used for measurement.